Retrying three times changed nothing. A developer at a marina, working on Claude Platform on AWS, is trying to put last season's berth-allocation agent on a daily timer, and each attempt is rejected with HTTP 400. His cron string and timezone look fine.

One cause to check is the agent itself. On Claude Platform on AWS, creating a scheduled deployment (a beta Managed Agents feature) for an agent that lacks the `execution_identity` field returns a 400 error. Each run creates its session as an IAM role, and that field names the role.

The old agent cannot be repaired, because the role can be set only at agent creation, and not in the Claude Console. The fix is to create another agent with the field set, using a role in the same AWS account, and to create the deployment for that agent:

```json
{"type": "aws_role", "role_arn": "arn:aws:iam::123456789012:role/example-role"}
```